Reading one million cached tokens on Claude Opus 4.8 costs $0.50, against $5 for the same amount of regular input. Writing to the cache costs more than regular input, and the rate depends on the duration chosen: $10 per million tokens for the 1-hour cache, or $6.25 per million for the 5-minute cache. Together these are the prompt caching prices for this specific model.